A market research service found a switch that makes tool inputs arrive sooner, and an engineer wrote a helper that stamps it onto every tool in every Claude API request. The service mixes live streamed chats, overnight non-streamed jobs and built-in web search. The helper is too broad, because `eager_input_streaming` is meant for user-defined tools on streamed requests.

There are three cases where the field should be left off:

- On non-streaming requests, such as the overnight jobs, it is ignored.
- On server tools, such as `web_search`, `code_execution` and `mcp_toolset`, it is not a valid field.
- A client with no way to handle invalid JSON should not use it, since turning off buffering changes the validation guarantee for tool input.

The engineer narrows the helper to set `eager_input_streaming: true` only on the service's own tools, only on streamed requests, and only where the client can deal with malformed input.